**`claude --debug` for MCP troubleshooting**

`claude --debug` enables debug logging in Claude Code:

```bash
claude --debug
```

The mcp-integration skill in the plugin-dev plugin recommends it for debugging a plugin's Model Context Protocol (MCP) servers and lists four things to look for in the output. These are MCP server connection attempts, tool discovery logs, authentication flows and tool call errors.